Five hours for the median task, with a range of 75 minutes to 20 hours, was 2.5 times the benchmark's own allowance, and 6 GiB to 96 GiB was three times each task's specified memory. Under those limits each model made 148 attempts, scored as a raw pass rate that moves 5 to 11 points from one run to another. Neither the public leaderboard nor the Claude Opus 5.5 system card's Terminal-Bench 4.0 results are comparable. These conditions describe Anthropic's Terminal-Bench 3.0 runs on Claude Managed Agents, August 27 to 28, 2026.